**Q: Does Anthropic assign route names in a Claude Enterprise MCP tunnel? And does routing go by URL path?**

You pick the names, and matching is done on the hostname. The tunnel stack in your network keeps one route for each Model Context Protocol (MCP) server. A route has a name of your choosing and a target, which is that server's internal HTTP or HTTPS URL. The name becomes a subdomain of your tunnel domain.

When a request arrives, the proxy container, `mcp-proxy`, compares its hostname with the routes. A request for `docs.abc123.tunnel.anthropic.com` goes to whatever internal URL the `docs` route points to. Keep in mind that an `http://` target leaves traffic unencrypted between the proxy and that server.